A sales representative for a packaging company has back-to-back appointments all afternoon and ten minutes at lunch. He wants to know what is next on his schedule and to arrive ready for it.

Calendar help is part of the Wispr Flow integration for Claude. The Wispr Flow listing in the Claude marketplace names three abilities under staying on top of a calendar: looking up upcoming meetings, resolving calendar invites, and preparing before walking in. Calendar events are among the things captured in Wispr Flow that Claude can work with once the account is connected.

The representative asks Claude, in everyday language, which meetings are coming up, and then asks for help preparing for the next one. If he has a calendar invite in hand, he can ask Claude to resolve it as well.